**I never enabled thinking on Claude Sonnet 5, so my output token count should be just the visible answer. Why is it higher?**

Omitting the thinking setting does not mean thinking is off. A request with no thinking setting leaves it at the model's default, and any thinking tokens are counted in the output tokens.

Anthropic's answer-format measurement shows how common this can be. On a 20-issue triage job on Claude Sonnet 5, with prompt caching on and no thinking setting in the request, about half of the responses included thinking. When you estimate output cost on Claude Sonnet 5, work from the output tokens reported for your responses instead of the length of the final text.